To validate the JWT-SVIDs (SPIFFE's signed identity tokens) that SPIRE workloads exchange for Claude API access, Anthropic needs the trust domain's signing keys. When the SPIRE OIDC Discovery Provider has a public URL, Anthropic can retrieve them itself: it fetches `/.well-known/openid-configuration` there and follows the returned `jwks_uri`. You get this behavior by registering the provider's URL as a federation issuer whose `jwks` type is `discovery`, as in `{"name": "spire-prod", "issuer_url": "https://oidc-discovery.prod.example.com", "jwks": {"type": "discovery"}}`.